# Worked example: steering a terminal session in Claude Code 2.1.359

Dana uses Claude Code 2.1.359 (January 5, 2027) on Amazon Bedrock, with the sandbox on and screen reader mode off. Her afternoon touches four changes from that release.

She types "add tests for the parser" and at once follows with "and update the README". Claude had not yet started thinking or replying, so the second message restarted the turn and both requests got a single answer.

Later a long shell command is running when she thinks of a correction. Sending the message moves the command to the background, and Claude reads her note sooner. The release added this on Bedrock, Vertex and Foundry, and for sessions with telemetry off.

A tool permission prompt appears for an action that she does not want. Dana types "stop" and presses Enter. Tool and network prompts were changed so that words other than "yes" count as No, and her word lands in the message box. That change applied outside screen reader mode.

Next the sandbox blocks a site that she trusts, and she picks "always allow". Version 2.1.359 stored this choice in user settings, so the site is allowed in every one of her projects, including those that she has not opened today.

Finally Claude calls the `ExitWorktree` tool with `discard_changes` to leave a git worktree. A subagent is still working there, so the worktree is kept. The release gave the same protection to a worktree in use by an agent team teammate.